Single individual participant video is a Zoom RTMS pattern, added in March 2026, for selecting one participant's camera stream at a time. The Zoom plugin for Claude recommends it for per-user vision processing, for a moderator-selected camera feed, and for deterministic participant focus instead of active speaker switching. It is not a multi-participant subscription feature, since RTMS currently supports only one individual participant video stream at a time.